**No trimming when the model changes**

Stripping earlier turns or thinking blocks isn't a step in handing a Messages API conversation to a different Claude model. The complete history goes in the next request, whether a router picked the new model or a fallback took over. In one direction the result is that reasoning carries over: a conversation started on Claude Haiku 4.5 and continued on Claude Haiku 5.5 retains it.